**Q: I'm new to this and have an idea for an agent. I assume that with Tines 3B I'd still have to put together and manage the infrastructure myself before building anything?**

That assumption doesn't match the product's description. According to the Tines 3B listing on the Claude Marketplace, teams can turn ideas into useful applications, agents and workflows with Claude "without needing to assemble and manage the underlying infrastructure." Tines supplies that infrastructure, along with the controls IT and Security teams use to support the software at scale, while Claude powers the agent itself. The listing presents this capability under the heading "Build with AI."